# Scheduled deployments: recurring work in Claude Managed Agents

Some agent tasks repeat at regular intervals, such as a nightly data sync, a weekly compliance scan or a daily digest. Claude Managed Agents handles this kind of work with scheduled deployments, which Anthropic introduced in public beta. A scheduled deployment ties an agent to a cron schedule, a recurring timetable. Every firing of the schedule begins a new session in which the agent completes its task, and there is no scheduler for the developer to build or host.

A live deployment remains under the developer's control. It can be paused, resumed or archived at any time, and extra runs can be triggered on demand between the scheduled ones.

Three customers show the range of uses. Teams at Rakuten have agents analyze spreadsheet data and produce a report or a deck on a weekly or monthly schedule. Rakuten says its power users also point the feature at production logs and metrics, "so a product manager can see the health of their application without creating an analytics dashboard."

Actively AI built a cross-account agentic search system for sales teams on Claude Managed Agents. Its customers want the answers refreshed regularly, and the team first wrote its own scheduling infrastructure. It later replaced that infrastructure with scheduled deployments, a change it says greatly simplified its stack and improved its product cycles.

Ando applies the feature to hiring and sales teams. Its agents autonomously watch channels for proposed next steps, follow up when those steps come due, and send meeting reminders.